**Summarizing a Claude Code conversation on demand**

Claude Code summarizes a conversation automatically near the auto-compact window, but you can trigger that summarization, known as compaction, yourself. The command is `/compact`. Adding text after it supplies a focus, which is optional:

```
/compact focus on the API changes
```

Before running it, keep in mind that an instruction existing only in the conversation might not carry over.